**Worked example: tracing one call through the Zoom plugin's iOS join function**

The iOS Session Join Pattern, a Swift example for the Zoom Video SDK in the Zoom plugin for Claude, defines this signature:

```swift
func joinSession(sessionName: String, userName: String) async throws
```

Suppose that an app calls it for a user named Ana who is entering a session named "design-review":

```swift
try await joinSession(sessionName: "design-review", userName: "Ana")
```

The function first fetches a token for "design-review" and "Ana". It does not join right away, because two setup lines come next:

```swift
try videoSDK.initialize(with: initParams)
videoSDK.delegate = self
```

The first of these initializes the SDK with `initParams`, and the second sets `self` as the SDK's delegate. Neither line uses the session name, the user name or the token. Only when both have run does the function call `videoSDK.joinSession`, handing over "design-review", "Ana" and the token. It finishes by starting audio and then video.

Ana's call thus passes through five stages in sequence: fetch a token, initialize the SDK, set the delegate, join the session, and start audio and video. Every stage except the delegate assignment is marked with `try`, so an error at any of them is thrown to the caller and the later stages do not run.

The trace ends once video has started, and the function itself has no code for the moment when Ana's token expires. The notes to the pattern address that case by advising that token expiry handling, meaning refresh or rejoin, be kept explicit in the app.